**Update Deployment URL on Claude Platform on AWS**

The beta Managed Agents Update Deployment endpoint has this address on Claude Platform on AWS:

```
https://aws-external-anthropic.$AWS_REGION.api.aws/v1/deployments/$DEPLOYMENT_ID
```

`$AWS_REGION` is the AWS region, and it sits inside the hostname, between `aws-external-anthropic` and `api.aws`. `$DEPLOYMENT_ID` is the unique identifier of the deployment being updated, a deployment being a configured instance of an agent. The path after the host, `/v1/deployments/{deployment_id}`, matches the path on the direct Claude API, and the request method is POST.